**Code review: prompt for a prototype-building agent on Claude Fable 5.2**

The agent runs on Claude Fable 5.2 through the Claude API, calls tools to edit files, and builds small apps that themselves call an LLM. This is the submitted prompt:

```text
You build prototype apps. Use a Claude model when an app needs an LLM.
Explain your design choices to the user.
```

**Comment 1: "a Claude model" gives the agent no string to put in code.** Apps that call an LLM need a model ID, the exact string that selects a model. Provide the readable name and the ID together: "When an LLM is needed, please default to Claude Opus 5.6 unless the user requests otherwise. The exact model string for Claude Opus 5.6 is claude-opus-5-6."

**Comment 2: nothing asks for communication during the run.** Claude Fable 5.2 might issue its first tool call without announcing its plan, and it sometimes sends few progress updates across a long series of calls. Request an opening line and regular updates.

**Comment 3: nothing asks for a wrap-up.** Claude's latest models might omit a verbal summary after tool calls and go directly to the next action. One sentence requests it.

**Comment 4: mark the format of the explanation.** An XML format indicator is a tag name that describes the style wanted inside it, and it is an effective way to steer formatting.

Suggested additions, beside the model string sentences from comment 1:

```text
Before your first tool call, say in one line what you are about to do, and give
regular updates as you work.
After completing a task that involves tool use, provide a quick summary of the work you've done.
Write the prose sections of your response in <smoothly_flowing_prose_paragraphs> tags.
```